`discord-community-event-promotions` is a skill included in Discord Messages Skills by Automations.app, a plugin listed in the Claude marketplace. It drafts five kinds of Discord event copy: promotion, reminder, agenda, cancellation and attendance text. The drafts use exact time zones and verified access details. As with the plugin's other instruction-only skills, no account is connected and nothing is sent.